A prototype agent worked well on a laptop, and now a platform engineer must run it for many customers. Each customer has their own logins to outside tools, and she doesn't want to hold a connection open just to learn when a person is needed or when spending hits its limit.

`CMA_operate_in_production.ipynb`, a Claude Managed Agents notebook in anthropics/claude-cookbooks, covers production setup. It includes MCP toolsets, vaults for per-end-user credentials, `inference_geo` pinning for residency, and the resource lifecycle CRUD verbs.

For her connection problem it shows two webhook patterns, `session.status_idled` and `session.budget_reached`, which provide human-in-the-loop and cost supervision without long-lived connections.

The vault-backed MCP example needs `GITHUB_TOKEN` set in addition to `ANTHROPIC_API_KEY`. A fine-grained personal access token with public-repo read is enough.